**Design note: how Claude Code addresses two cloud providers**

Claude Code can learn where to send requests from short identifiers or from a URL. Microsoft Foundry and Claude Models on Google Cloud (Anthropic managed) both offer the two styles, but they arrange them differently.

**Microsoft Foundry: two alternatives.** `ANTHROPIC_FOUNDRY_RESOURCE` takes the resource name, and `ANTHROPIC_FOUNDRY_BASE_URL` takes the full base URL of the resource. A configuration uses the first form:

```bash
export ANTHROPIC_FOUNDRY_RESOURCE="my-resource"
```

or the second:

```bash
export ANTHROPIC_FOUNDRY_BASE_URL="https://my-resource.services.ai.azure.com/anthropic"
```

The resource name is required if the base URL is not set. The two values are not interchangeable, because Claude Code refuses a URL or host name in `ANTHROPIC_FOUNDRY_RESOURCE`.

**Claude Models on Google Cloud (Anthropic managed): identifiers plus an override.** `ANTHROPIC_GOOGLE_CLOUD_PROJECT` supplies the Google Cloud project ID. `ANTHROPIC_GOOGLE_CLOUD_LOCATION` supplies the Google Cloud location, which Claude Code places in the request URL, and leaving it unset yields `global`. Separately, `ANTHROPIC_GOOGLE_CLOUD_BASE_URL` overrides the endpoint URL, which suits a setup that routes requests through an LLM gateway.

| Need | Variable |
| :- | :- |
| Name a Foundry resource | `ANTHROPIC_FOUNDRY_RESOURCE` |
| Give a Foundry resource's full base URL | `ANTHROPIC_FOUNDRY_BASE_URL` |
| Identify the Google Cloud project | `ANTHROPIC_GOOGLE_CLOUD_PROJECT` |
| Choose a Google Cloud location other than `global` | `ANTHROPIC_GOOGLE_CLOUD_LOCATION` |
| Override the Anthropic-managed Google Cloud endpoint | `ANTHROPIC_GOOGLE_CLOUD_BASE_URL` |

The Google Cloud setup also requires a workspace ID in `ANTHROPIC_GOOGLE_CLOUD_WORKSPACE_ID`, unless Claude Code is v2.1.307 or later and the base URL override is set. Google Cloud's Agent Platform has its own variables, `ANTHROPIC_VERTEX_BASE_URL` and `ANTHROPIC_VERTEX_PROJECT_ID`.